During code review, a senior engineer flags a branch in a colleague's event reader for a field-service agent. It handles three known answers to sign-in requests and, for anything else, leaves the prompt on the technician's screen as still pending.

That fallback is backwards for Claude Managed Agents on Amazon Bedrock (beta API). A `user.mcp_elicitation_response` event answers an `agent.mcp_elicitation`, which is an MCP server's request for a person to act. Its `response` has the types `accept`, `decline` and `cancel`, and more types can be added. A client that reads a type it does not recognize should treat the elicitation as answered.

The fix in Python, working on an event from the List Events response, closes the prompt whatever the type is:

```python
if event["type"] == "user.mcp_elicitation_response":
    pending.discard(event["mcp_elicitation_id"])
```

Here `pending` is the application's own set of unanswered elicitation ids.